A PHP admin panel for a wedding-planning assistant has a box labeled "former storage locations," and it shows nothing even though the team removed a bucket from its settings that morning. The assistant runs Claude on Google Cloud's Agent Platform with Enterprise Frontier Safeguards (EFS), a beta feature that writes encrypted copies of covered prompts and responses to the project's Cloud Storage buckets.

The box reads from the project's data controls, where old buckets are listed under `retired_buckets`. The PHP and Java SDKs name that field `retiredBuckets`, and the C# and Go SDKs name it `RetiredBuckets`. A bucket enters the list only after EFS has stopped using it for new data, so an empty list after a removal can simply mean that point hasn't been reached. Meanwhile the bucket must keep working with its granted access, because Anthropic needs it for data already stored.